**What's behind `-32602 Can not found tool: ... in this MCP Server` when I use the Zoom plugin's MCP connector?**

Two likely causes are given in the Zoom plugin's zoom-mcp runbook: the wrong endpoint surface or the wrong tool name. Put simply, either the request is going to a server that doesn't offer that tool, or the name you used doesn't match one of its tools.

The runbook's fix is to re-run `tools/list` and use the current tool names for the active MCP server. For reference, it expects `search_meetings` among the main Zoom MCP tools and `get_file_content` on the dedicated Zoom Docs server.